Claude Mythos 5.1 has the widest async tools availability in its family. It is listed for the Claude API, both Claude Models on Google Cloud offerings (Anthropic managed and Google managed), Microsoft Foundry (hosted on Anthropic), Amazon Bedrock, and Amazon Bedrock (bedrock-runtime), where support is through InvokeModel only, not Converse, and is unavailable in AWS GovCloud. Claude Platform on AWS and Microsoft Foundry (hosted on Azure) don't list it. Async tools let an application on the Messages API answer a slow tool call as running and send the outcome in a later message.